One call to the timetable tool of a rail journey assistant returns every departure from a major station for the day, thousands of rows. The traveler wants only trains to one city after 6 p.m. As a workaround, the developer truncates the response, which sometimes cuts off the evening rows that matter.

Large intermediate results that should be filtered before reaching the context window are a case for programmatic tool calling in the Claude API. Claude writes a script that runs in the code execution container. When the script calls the timetable tool, the container pauses, the call executes, and the full result returns to the running code instead of Claude's context.

The script can then keep the rows that match the destination and time using normal control flow. Only its final output, the short list of suitable trains, returns to Claude, so the truncation is no longer needed.